An agent representing a buyer has a new deal under contract and two chores: get the title work started with the company she usually uses, and send a question to the people handling an earlier closing. She would like an assistant to help, but she worries that it might send something she hasn't read.

The Qualia Connect plugin for Claude covers both chores and addresses the worry. Qualia Connect is where agents, lenders and other closing parties work with their title company. Its Claude marketplace listing says that users can read the documents their title company shared, message the people on an order, and place new title orders with a title company they work with. Messages and orders are shown to the user in full and sent only after the user confirms, so she reads each one before it goes out.